A sports-scores widget writes short match headlines on Claude Sonnet 5.5 with up-front reasoning switched off. The team plans to move to Claude Sonnet 5.6 and expects to change only the model name.

More has to change. Claude Sonnet 5.6 always thinks, and it is not among the models that can turn thinking off. The widget's current Messages API setting, `thinking={"type": "between_tools"}` in the Python SDK, is the off value for Claude Sonnet 5.5 at `high` effort or lower. Code that turns off thinking fails on a model that always thinks, so that argument has to go in the migration.

The starting point for moving a thinking-off workload to Claude Sonnet 5.6 is `low` effort. Low effort works both on models that allow thinking off and on models that always think, so the team can use it on either version.